`rbac_group_id` is the field that takes the place of `group_id` for RBAC group members in the Admin API, as of Claude API version `2026-10-21`. The change affects two responses: the group member objects themselves, and the response returned when a member is removed from a group. Neither one returns `group_id` in that version.